Someone who already knows Claude Code and wants everything it can do available from a program, running headless, does not have to give up features to get there. The Claude Cookbook's chief of staff tutorial, dated September 12, 2025, describes a library that matches Claude Code feature for feature and exposes those capabilities programmatically. That library is the Claude Agent SDK, which the tutorial's text calls the Claude Code SDK and demonstrates in Python.